The call order for Claude for Manufacturing live dashboards depends on whether the dashboard exists yet. For an existing one, the skill does a `read`, then a `query` of the history, then a `set` of this run's records, and only afterwards computes and publishes. Should the publish fail, the history is already stored and the next run renders it. On the first run the order flips: the skill publishes first, because the database belongs to the artifact and there is nowhere to write until it exists, then uses `batch` to write the records against the new URL.